**How to frame a question for the CoCounsel Legal plugin for Claude**

CoCounsel Legal subscribers can use this plugin to run Westlaw Deep Research from Claude. These steps keep a request within what it is designed to handle.

1. **Confirm that the law is U.S. law.** The plugin researches federal and state law in the United States by jurisdiction, and it is not meant for foreign or non-U.S. law.

2. **Write in natural language.** The tool expects an ordinary question, so a Boolean search query is the wrong input.

3. **Ask the legal question in the abstract.** The skill researches what the law says. It is not meant to identify the causes of action that a client could bring, because it does not assess whether a given set of facts states a claim. Applying the law to a specific scenario is excluded as well.

4. **Read the report and its links.** The result is a fully cited report whose citations link to Westlaw and Practical Law sources.

5. **Continue in the same conversation.** Follow-up questions can be asked there with no need to restart the research. Once a research conversation is complete, a user can come back to it later and retrieve the report.

6. **Look up help when needed.** The connector guide is at https://legal-mcp.thomsonreuters.com/docs/connector-guide, and the support address is cocounselsupport@tr.com.